`tools` is an optional frontmatter field that lists which tools a Claude Code subagent, a specialized assistant defined in a Markdown file, can use. Write the value as a comma-separated string or as a YAML list. Leaving the field out means the subagent inherits every tool available to subagents. When none of the listed entries resolves to a tool, the subagent usually fails to launch, and the error names those entries.

```yaml
---
name: code-reviewer
description: Reviews code for quality and best practices
tools: Read, Grep, Bash
---
```